The owner of a yoga studio wonders why her assistant keeps one running schedule of posts rather than handing her a fresh batch each month. In the social-content-engine skill of Anthropic's small-business plugin, the content calendar is treated as the durable artifact. The skill's gotchas file says the calendar is the reason the skill is a content operation and not a campaign generator. It warns of two costs when a run starts from a blank calendar. First, the owner has to re-approve dates she already approved. Second, posts scheduled last month quietly get duplicated or dropped. Its bad example has an owner asking "Give me another month of posts," a fresh 30-day calendar built from scratch, and two rows colliding with posts already scheduled in HubSpot.